**A large database and a slow migration on Kubernetes**

A big database may simply take longer to migrate than Helm is willing to wait. When the logs of self-hosted Claude Managed Agents look clean after a hang or timeout, let the migration Job complete before issuing another `helm upgrade`. The Job outlives Helm's timeout, and an early retry would restart an index build that hasn't finished. Its status comes from `kubectl -n cma-server get job $server-migrate`, where `$server` is the name of the server's Deployment.